Suppose an incident thread was archived while its text still described the incident as active. Anthropic's On-Call Kit treats that incident as resolved, and the same holds for a deleted thread or an archived or deleted channel. The frozen text carries no weight, since no one works an incident in a place that is gone. For Claude, lifecycle rules like this one shape only what gets reported, because changing an incident's state is something the policy never lets it do. Both points come from ONCALL.md, the kit's standing on-call policy template.